A support manager remembers working in three chats on Tuesday, yet the usage export his admin pulled shows only two. He had Chat and Cowork unified turned on, the mode that puts Cowork's features inside claude.ai chat. The export comes from List User Activity (`GET /v1/organizations/analytics/users`), which requires a Claude Enterprise plan and an API key with the `read:analytics` scope.

The field `chat_cowork_unified_metrics.chat.distinct_conversation_count` counts distinct chat conversations the user participated in while that mode was on. A chat can be left out on a day when all its messages count in `sessions.message_count`, so the admin should check that field for the missing activity. The conversation count is approximate over a date range, with typical error under 2%, and null on aggregated rows where a distinct count cannot be computed.